**Q: I'm fairly new to the TRES plugin, so bear with me. In the report analyzer's summary, I gather "notable items" are things like my biggest holdings, and "action items" are the stuff I actually need to go look at or fix. Have I got that right?**

Yes. In the findings format that the tres-report-analyzer skill of the TRES Finance plugin for Claude Code gives Claude, notable items are the largest transactions, the top holdings and the biggest movers, described as "things worth knowing." Action items are specific things you should investigate or fix. Notable items come third in the summary, after red flags and key metrics, and action items come fourth, included only if there are any.